`use-zapier.md`, part of the build-connector skill in Anthropic's Small Business plugin, estimates a Zapier task bill in three parts. Volume is the number of calls per month, taken from the owner's own numbers, so 40 work orders a day is about 1,200 a month. Tier means the current plans and task allowances listed at `zapier.com/pricing.md`. Overage is what happens past the limit, since plans differ on whether calls pause or bill as overage, and a paused plan is silent. The file tells Claude never to quote pricing from memory, because Zapier changes tiers and allowances regularly.